# Questions and answers: where Agent SDK permission settings come from

**Can rules live in a file instead of in code?**
Yes. A Claude Agent SDK project can keep allow, deny and ask rules in `.claude/settings.json`, and Claude Code picks them up by default. An app that sets `settingSources` (TypeScript) or `setting_sources` (Python) has to list `"project"` there, or those rules won't apply.

**Is the permission mode fixed once a session starts?**
No. The mode, which is the global control on Claude's tool use, can change while a session streams, and the new value is effective immediately. In TypeScript the method is on the object that `query()` returns:

```typescript
const q = query({
  prompt: "Help me refactor this code",
  options: { permissionMode: "default" }
});

await q.setPermissionMode("acceptEdits");
```

A Python `ClaudeSDKClient` named `client` does it with `await client.set_permission_mode("acceptEdits")`. A typical moment for the change is just after reviewing Claude's first approach.

**What separates `plan` from `auto`?**
In `plan`, Claude explores and plans. In `auto`, a model classifier examines actions like shell commands and network requests and allows or blocks each one that it reviews.

**Does a subagent's own `permissionMode` always count?**
Not when the main session is in `plan`, `acceptEdits`, `auto` or `bypassPermissions`, because subagents inherit those four modes. A subagent whose `AgentDefinition` specifies `permissionMode: "acceptEdits"` runs in plan mode if the main session does, which keeps delegated work from bypassing review of the plan. The definition's value matters under a `default` or `dontAsk` main session, subject to limits on `"bypassPermissions"` and `"auto"`.